**First Helm install of a Claude Enterprise MCP tunnel, and the setup step died. What should I look for, and do I have to start over?**

Read the setup Job's log:

```bash
kubectl -n mcp-tunnel logs job/mcp-tunnel-setup
```

If your install has another name, use it in place of `mcp-tunnel`. When the setup component fails, it logs `init failed` along with the cause. A status such as 401 can follow the words `registering certificate`, and in that case you apply the fix for that status.

After you correct the cause, the usual next step is to run setup again. Some errors call for a different step: a 400 for an archived tunnel, for example, means setting up a new tunnel.